**Incident report: a cleanup left one Claude Enterprise member without a spend limit**

*Summary.* An administrator removed several old per-user overrides through the Spend Limits API, which is available to Claude Enterprise organizations only. Most of the affected members fell back to another limit. One member ended up unlimited.

*Background.* The limit that applies to a member's spend is the effective spend limit, resolved from a hierarchy of scope levels. A per-user override, set with `POST /v1/organizations/spend_limits`, pins the member to a chosen limit regardless of what they would otherwise inherit. Without an override, the member inherits the limit of their group (if the organization uses group-based limits), their seat tier or the organization-wide default.

*Cause.* The administrator called `DELETE /v1/organizations/spend_limits/{spend_limit_id}` with an Enterprise Admin API key holding `write:spend_limits`, the scope that both setting and clearing an override require. The script assumed that a fallback always exists. Deleting an override restores the inherited limit, but when there is nothing to inherit, the member is left unlimited. No inherited limit existed for this member.

*Detection.* A routine read of `GET /v1/organizations/spend_limits/effective` exposed the gap. That endpoint returns every current member with the resolved limit, its `source` and period-to-date spend. It needs the `read:spend_limits` scope, as does `GET /v1/organizations/spend_limits/{spend_limit_id}`.

*Actions.*

1. The override was set again with `POST /v1/organizations/spend_limits`.
2. The cleanup script now rereads the effective list after each delete and logs the member's limit and `source`. The value `user` marks a per-user override, while `seat_tier`, `rbac_group` and `organization` name the inherited levels.
3. The logging step falls through on any scope type it does not recognize instead of failing, because scope types are an open set.